**Design Note: Persistent Context for a Reporting Agent**

*Problem.* Our reporting agent runs on Claude Managed Agents and gets a new session for each request. By default no session sees what the agent learned in a previous one, so users repeat their formatting preferences every time.

*Proposal.* Adopt a memory store, the public beta feature that keeps small text documents at workspace scope across sessions. Our service is written in TypeScript, so it creates the store with `client.beta.memoryStores.create({...})`. A Go service would call `client.Beta.MemoryStores.New(ctx, ...)`, and a Python one `client.beta.memory_stores.create(...)` with `name` and `description`.

*Access path.* Each session includes the store in its `resources[]` array. The store then appears in the container as a mounted directory, a system-prompt note points the agent to it, and the regular file tools handle reading and writing.

*File layout.* Each memory is one text file addressed by `path`, capped at 100KB. We will split content by topic into many small files, for example one for date formats and one for project context, in preference to a single growing document.

*IDs in our logs.* The prefix shows the level: `memstore_...` is the workspace-scoped store, `mem_...` is a memory within a store, and `memver_...` is a version of a memory.

*Exclusions.* The API key for our data warehouse stays out of the store. Memories are returned word for word into later contexts, so the key would resurface in every subsequent session mounting it. The key goes into a vault `environment_variable` credential.